A developer's code-refactoring agent makes many tool calls per job. She added a line to her prompt asking Claude to "be economical," hoping it would spread its work sensibly over the whole job.

A task budget on the Claude API is built for this pacing. It tells Claude how many tokens an agent loop has, covering the whole task. It is a target and not a cap, so she shouldn't treat it as a guarantee that the job stops at that number.

The hard limit is `max_tokens`, which works at a different scope. It caps thinking (Claude's reasoning) and text together on a single request, and each request of a tool loop has its own. A value that's too low cuts off the answer. Pacing across the job comes from the task budget, and the ceiling on any one request comes from `max_tokens`.